A product deployed on the Claude API, Claude Platform on AWS, Claude Models on Google Cloud (Anthropic managed), and Microsoft Foundry (hosted on Anthropic) can use one model everywhere for tool calls made from Claude-written code. Fifteen models qualify. In the Opus family they are versions 5.6, 5.5, 5, 4.8, 4.7, 4.6, and 4.5, and in the Sonnet family 5.6, 5.5, 5, and 4.6. Claude Fable 5.2, 5.1, and 5 qualify too, as does Claude Haiku 5.5. All fifteen are listed for programmatic tool calling through the Messages API on every one of those platforms.